**Is it safe to pick the error format purely by endpoint? One parser for `/v1/messages`, another for `/v1/chat/completions`, both with Claude linked billing.**

Almost, but one case crosses over. In Claude Platform OAuth linked billing (beta), a `401` for an access token has the `/v1/messages` error form and the `request-id` header on both endpoints.

Other refusals on `/v1/chat/completions` set `error.type` to `invalid_request_error`, put the error type in `error.code`, and return `x-request-id`. A parser built only for that form would look in the wrong places when a customer's access token gets a `401`. Route that response to your `/v1/messages` parser. It has no error code, so match it on the status and `error.type`.